Running tools, crossing the network, sitting in queues, going through a compaction, retrying after a rate limit and executing the application's own processing all add to how long a Claude API task takes. In the approximate breakdown of task time, these are treated as time outside the model. They are added to calls × time to first token and output tokens ÷ output speed as a third term, labeled "everything else".